Edits to a bike-share operator's fleet tools have stopped deploying on their own. A week earlier, an engineer paused automatic rollouts to fix a wrong address in the link between Claude and those tools, then moved on to other work.

The link is a Claude Enterprise MCP tunnel managed with Argo CD, and the last step of the domain or ID correction was missed. The procedure opens by turning off automated sync, because automated sync deploys each edit immediately. It also has the engineer record `setup.skip` and set it to `false`. Once the correct value is deployed and unused credentials are revoked, both changes are undone: `setup.skip` returns to its recorded value, and automated sync goes back on.

The engineer finishes any remaining revocations, then restores both settings. For a research preview tunnel, these instructions apply only on release 3.0.0 or later.